**Running a custom tool only when it is permitted**

A Claude Managed Agents (beta) client should execute a custom tool when the call is allowed or approved, and send no result for a denied call, since the server supplies that answer. The loop ends on an idle event whose stop reason is anything other than `requires_action`. This Python version uses your own `approved_by_user` and `call_tool` functions and does not reconnect after a dropped stream:

```python
with client.beta.sessions.events.stream(session.id) as stream:
    for event in stream:
        if event.type == "agent.custom_tool_use":
            run = event.evaluated_permission == "allow"
            if event.evaluated_permission == "ask":
                run = approved_by_user(event.name, event.input)
                client.beta.sessions.events.send(
                    session.id,
                    events=[{
                        "type": "user.tool_confirmation",
                        "tool_use_id": event.id,
                        "result": "allow" if run else "deny",
                    }],
                )
            if run:
                client.beta.sessions.events.send(
                    session.id,
                    events=[{
                        "type": "user.custom_tool_result",
                        "custom_tool_use_id": event.id,
                        "content": [
                            {"type": "text", "text": call_tool(event.name, event.input)}
                        ],
                    }],
                )
        elif (
            event.type == "session.status_idle"
            and event.stop_reason.type != "requires_action"
        ):
            break
```

The field that drives the decision is `evaluated_permission` on `agent.custom_tool_use`.